Completion time decides which cache lifetime fits a Claude batch job. Since such requests often finish only after a span of 5 minutes to 1 hour, a cached prefix with a minimum lifetime of 5 minutes is typically the weaker option. The longer of the two lifetimes matches that span and can lead to more requests reading the stored prefix, though hits in a batch are never more than best-effort. A developer pairing prompt caching with the Message Batches API should therefore typically choose the 1-hour cache over the 5-minute cache.